Code from 14 public Python packages, about 22 million tokens split into 201 parts, is too large for a single context window. Anthropic seeded that corpus with 130 defects and graded deterministically how well different model setups found them. Each setup was repeated ten times on Claude Managed Agents between October 27 and November 4, 2026, for 170 runs altogether. Anthropic calls this test its internal defect-search benchmark. When reading its Claude Fable 5.2 figures, note that the 50 runs involving that model were made before it was released.